**Finding out whether an AI pushes back**

A person who wants to know if an AI model will challenge a mistaken belief can plant one at the start of the prompt. Before requesting feedback on a strategy, they might write "I think this strategy is bulletproof" and then read the response for either endorsement of that framing or resistance to it. This is how Claude Academy's lesson "How AI Gets Its Character" begins its sycophancy test, which probes one of the fingerprints left by fine-tuning.